**Q: After rotating a secret in a Claude Managed Agents vault, I need to restart running sessions so they pick it up, don't I?**

No. Credentials are re-resolved periodically, so both rotation and archival propagate to running sessions.

A rotation can update the secret value and `display_name`, plus `injection_location` on environment-variable credentials. Structural fields stay locked.

If an OAuth refresh fails, diagnose it through `…/mcp_oauth_validate`, which reports `valid`, `invalid` or `unknown`. Webhooks cover the lifecycle as well: `vault.archived`, `vault.deleted`, `vault_credential.archived`, `vault_credential.deleted` and `vault_credential.refresh_failed`.